Fatima is designing an admin screen that will show a customer's stored record, and she wants to lay out the rows before any live data is connected. She asks her teammate which keys appear at the outer level of the JSON that Anthropic sends back.

The screen will be fed by Get User Profile, the beta Claude API endpoint `GET /v1/user_profiles/{user_profile_id}`, which returns the record of an entity that a platform serves. Its example 200 response has twelve top-level fields:

- `id`
- `access_type`
- `created_at`
- `enforcement_actions`
- `enforcement_status`
- `external_user_details`
- `metadata`
- `name`
- `policy_attestations`
- `programs`
- `type`
- `updated_at`

In that example, `external_user_details` and `programs` are nested objects with contents, while `metadata` and `policy_attestations` are empty objects. Fatima gives the two filled objects their own panels.